**Q: How do I make a file I upload for Claude last only one day, and confirm when it runs out? Python.**

Pass `expires_in_seconds` to `client.files.upload` in the Claude Files API, then read `expires_at` on the object that comes back. One day is 86400 seconds, counted from the upload.

```python
import anthropic
from pathlib import Path

client = anthropic.Anthropic()

temporary = client.files.upload(
    file=Path("report.pdf"),
    expires_in_seconds=86400,
)
print(f"Expires at: {temporary.expires_at}")
```

This uses `client.files` with no beta header, which needs Anthropic Python SDK 0.124.0 or later. Valid values run from 3,600 to 7,776,000 seconds, and you can't change the value once the file is uploaded.